Every Monday, Wei Ling's manager asks how the Facebook, Instagram and TikTok ads did last week and where shoppers dropped off, and she spends hours stitching numbers from separate platforms. Adspirer Social Ads, a Claude marketplace agent for Meta Ads and TikTok Ads, offers cross-platform reporting, according to its listing. The metrics it names are ROAS (return on ad spend), CPA (cost per acquisition), CPM (cost per thousand impressions), CPC (cost per click), CTR (click-through rate), frequency and spend. For the drop-off question, it provides conversion-funnel analysis from impression to purchase. Wei Ling can request both the platform figures and the funnel view from the same agent.